A consultant preparing slides for a manufacturing client wants plugin usage split by the app it happened in. His parser looks for a `product` value in every row and finds none.

In Get Plugin Usage (`GET /v1/organizations/analytics/plugins` in the Claude API), `product` appears only when the request grouped by it. He adds the grouping, using a key with the `read:analytics` scope:

```bash
curl "https://api.anthropic.com/v1/organizations/analytics/plugins?group_by%5B%5D=product" \
    -H 'anthropic-version: 2026-10-21' \
    -H "Authorization: Bearer $ANTHROPIC_API_KEY"
```

The query string is `group_by[]=product` with the brackets URL-encoded. Rows then carry one of three values: `cowork`, `claude_code` or `chat_cowork_unified` (Cowork's features inside claude.ai chat). These are the only surfaces with plugin attribution, so his chart needs no `chat` or `office_agent` category for this endpoint.